**One of our customers has three teams, each with a separate Claude organization. Another already has a user profile with us. What do I need to create before linking them with Linked billing?**

In Linked billing (a Claude Platform beta), count Claude organizations: each one that will link needs its own user profile, the record in your organization that stands for a customer. The three-team customer therefore gets three profiles. If those teams shared a single Claude organization, one profile would cover all of them.

For each new profile, send a name and `reference_id`, which is your own ID for the customer. The second customer needs nothing created. Skip that step and link the profile you already have, provided it isn't archived. Linking leaves its ID and usage history unchanged.